How much a developer has to build for Claude to use tools depends on where the tool schemas and functions come from. If the developer authors all of them, the approach is direct tool use. If they arrive predefined from a dedicated server, the development effort drops dramatically, while Claude is still using tools just as in the first case. That second approach is the Model Context Protocol (MCP), and the supplier is an MCP Server.